The audience setting on an Okta custom authorization server determines the `aud` claim of the access tokens that the server issues. For Workload Identity Federation with the Claude API, it must be set to exactly this value:

```
https://api.anthropic.com
```

Anthropic validates each Okta token's `aud` claim against that fixed value, so the audience is not a name the organization chooses freely.